A running agent, a mental model of the server-side loop and a roadmap to production features are what Anthropic says attendees take away from one of its Managed Agents workshops. Getting there takes six functions, which between them handle defining the Agent, Environment and Session, streaming events and connecting custom tools. The on-demand session that follows this plan is "How to ship and scale agents with Claude Managed Agents."